**Q: I'm not technical at all and have never built an automation. With the Zapier connector, how much of the setup would I be doing myself, and could Claude switch something on before I've seen it?**

You describe the automation in plain words, and Claude handles the construction. The Zapier connector's listing in the Claude marketplace lays out the sequence: Claude builds the automation, tests it, and turns it on when you approve. Your approval is the condition for activation. A description can be as simple as the listing's own example, "When a new lead comes in, add it to my CRM and text me." Another example there has a form submission add a Google Sheets row and email your team.